A colleague told Tomás, an operations lead at an investment firm, that Anthropic publishes finance tooling for Cowork. He wants to know where it is kept and how it is organized before he recommends it to the deal teams.

The financial services plugins are stored in a public GitHub repository:

```
https://github.com/anthropics/financial-services
```

Tomás can add that repository to Cowork as a marketplace, after which its plugins become available to browse and install. The set has two layers. One core plugin, financial analysis, is the foundation. Add-on plugins for investment banking, equity research, and private equity build on top of it. A team installs the core first and then picks the add-ons that match its work, so the firm's buyout group would take financial analysis plus private equity.